**Where Office add-in manifests and storage sit on macOS**

Two separate subtrees exist within an Office app's macOS container, `~/Library/Containers/com.microsoft.<app>`. `Data/Library/WebKit/WebsiteData` holds storage, and `Data/Documents/wef` holds the add-in manifests. The separation matters to anyone who clears a manifest, because that operation is supposed to leave a user's chat history untouched. In Anthropic's claude-for-msft-365-install plugin, the `verify` skill calls this promise the plugin's "load-bearing claim".